Fullscreen rendering, a research preview in the Claude Code CLI, draws the interface on the terminal's alternate screen buffer, the same approach that `vim` and `htop` take. It also limits its work to the messages that are currently visible and doesn't render the rest of the conversation. The result of this design is a smaller amount of data sent to your terminal each time the display updates.